A QA engineer is puzzled: yesterday's tutoring session gave different homework hints than today's. His team revises the agent's system prompt often, and he wants to see which configuration each session was given.

On Amazon Bedrock, a Claude Managed Agents session carries that record. In the session object returned by the beta Create Session endpoint (`POST /anthropic/v1/sessions`), the `agent` field is the session's own copy of its agent. It includes `id`, `name`, `description`, `model`, `system`, `mcp_servers`, `skills`, `tools`, `multiagent` and `version`.

The `version` number is the agent version the session was created from. Passing only the agent ID string at creation pins the latest version for that session, so comparing `agent.version` and `agent.system` across the two sessions shows him whether they started from different configurations. `system` and `description` are null if unset.